**Rejecting an operation from a bash hook script**

Blocking a tool call from a script in a Claude Code plugin takes two steps in Anthropic's examples: send the reason to stderr, either as plain text or as JSON such as `{"decision": "deny", "reason": "Path traversal detected"}`, and then run `exit 2`. Before deciding, the script captures stdin and extracts the value to check with jq:

```bash
input=$(cat)
command=$(echo "$input" | jq -r '.tool_input.command')
```

For Write calls the filter is `jq -r '.tool_input.file_path'`. This is how the example command hooks, meaning hooks that run a shell script, are written in the plugin-dev hook migration guide.